Before touching the parsed result of a streamed structured-output request, code on the `anthropic` Python SDK 1.x should confirm how the response stopped. The pattern is to collect the final message inside the `with` block, raise a `RuntimeError` that reports the stop reason when it differs from `"end_turn"`, and only then read the object parsed into the requested type (`Order`, a Pydantic class). That object lives on `parsed_output`.

```python
with client.messages.stream(..., output_format=Order) as stream:
    message = stream.get_final_message()
if message.stop_reason != "end_turn":
    raise RuntimeError(f"No structured output: {message.stop_reason}")
order = message.parsed_output
```